**Can I call our Claude Desktop on 3P plugin marketplace `org`? Any naming rules?**

Not `org`, because that name is reserved, as are `unknown` and `org-provisioned`. The `name` field in `marketplace.json`, the catalog file that lists your plugins, follows these rules:

- It has at most 128 characters.
- It uses only ASCII letters, digits, periods, underscores, and hyphens.
- The first character is a letter or a digit.
- The last character isn't a period.

A name such as `acme-internal` passes. `-acme` fails on its first character, `acme.` fails on its last, and `acme internal` fails because a space isn't an allowed character.